A gateway-aware `/login` flow, managed settings that the Claude Code client applies automatically at sign-in, and consistent policy enforcement on every request all have the same cause, according to Anthropic: client and gateway are built together. The `claude` binary that developers already install also contains the server component, which Anthropic builds and ships as the Claude apps gateway.